**Q: I found a paper I'd like to reproduce. Can Claude track down the code or data through Lacuna Research?**

With the Lacuna Research connector added, Claude can find three kinds of resources that are linked to papers: code repositories, datasets and models. The connector's Claude marketplace listing names GitHub, Hugging Face and Zenodo as the places for these resources. For a reproduction attempt, that means you can ask Claude for the repository, dataset or model linked to the machine learning paper you have in mind. The capability concerns resources linked to papers in Lacuna's knowledge graph of ML and AI research.